**One upgrade task lives outside the cluster**

Editing `values.yaml` is not the whole job when a Claude Platform MCP tunnel (research preview) moves from Helm chart 1.x to 2.0.0. Installs that use programmatic access also depend on a Workload Identity Federation rule, and that rule's scope needs updating in the Console. Replace the organization-level `org:manage_tunnels` with `workspace:manage_tunnels`.